**`permissions.blockReadsOutsideWorkingDirectories` in Claude Code**

`permissions.blockReadsOutsideWorkingDirectories` is the Claude Code setting for blocking file reads outside the working directories. It appeared in version 2.1.257 (September 1, 2026) together with a new prompt in the auto permission mode. That prompt was shown a single time, ahead of the first read of a file outside the working directories, and it offered blocking such reads as an option.